A publisher tags its back catalog of articles in large overnight jobs through the Batch API on Claude Platform. Its organization has a Legacy Zero Data Retention (ZDR) arrangement. The developer plans to run the jobs from a workspace recently moved to Enterprise Frontier Safeguards (EFS), assuming that the move left the old arrangement behind.

In general, the Batch API works with Anthropic Human Review off. That setting is the review of automated safety monitoring findings by a small Anthropic team, and EFS workspaces always have it off. Organizations with a Legacy ZDR arrangement are the exception, and the exception reaches their workspaces that have moved to EFS too. The publisher's plan therefore won't work.

Two alternatives remain. The developer can send the tagging requests through the Messages API instead, or submit the batches from a workspace where Anthropic Human Review is on.